Fulfil is an ERP (enterprise resource planning system) for growing e-commerce brands. A Fulfil connector is listed in the Claude marketplace on claude.com, and it lets users ask questions and get work done in Fulfil through Claude. The listing names five areas the connector covers: orders, inventory, fulfillment, EDI (electronic data interchange) and accounting.